**Q: Isn't a second advisor call wasteful when the advisor already saw my agent's search results and recommended something different anyway?**

Seeing evidence and weighing it properly are separate things. Anthropic's suggested advice-handling block for Claude's advisor tool (beta) notes that the advisor model saw the evidence but may have underweighted it. So when data the executor model already retrieved points one way and the advisor points another, the executor is told not to switch silently. It surfaces the conflict in one more call, along these lines:

```text
I found X, you suggest Y, which constraint breaks the tie?
```

On cost, the block's position is that this reconcile call is cheaper than committing to the wrong branch.